**Q: Building an edit form for existing Claude Managed Agents sessions. Which agent fields should be editable, and which should I grey out?**

Leave two editable: `tools` and `mcp_servers`. In Claude Managed Agents (beta), those are the only parts of a session's agent configuration that can change after creation. Grey out `model`, `system` and `skills`, which keep the values they had when the session was created. The `inference_geo` pin belongs to the model configuration, so it is locked as well.

Your save button also needs a condition. Even the two editable fields accept an update only while the session's status is `idle` and no workflow run is open. An open run, running or paused, makes the update return a 400 error.